**Postmortem: a failed rollout from Claude Opus 5 to Claude Opus 5.6**

*Summary.* In this illustrative incident, a Python service that runs agentic coding jobs changed its model to `claude-opus-5-6` and every request came back with a 400 error.

*Cause.* The service had run with thinking off and still sent this field:

```python
thinking={"type": "disabled"}
```

Claude Opus 5.6 rejects `thinking: {"type": "disabled"}` with a 400 error no matter which effort level accompanies it. Effort is the parameter that controls how many tokens Claude spends, and lowering it would not have cleared the error. The fix was to omit the `thinking` field, which is spelled `Thinking` in C# and Go.

*Follow-up 1: control thinking with effort.* Adaptive thinking is always on for Claude Opus 5.6, and where adaptive thinking is available, effort is the recommended way to set its depth. The team noted that effort is a behavioral signal, not a strict token budget. At a low level the model still thinks about difficult enough problems, though less than at higher levels.

*Follow-up 2: enlarge the output limit.* On Claude Opus 5.6, thinking counts toward `max_tokens` even when the thinking content isn't returned. The parameter is `maxTokens` in Java and PHP and `MaxTokens` in C# and Go. For agentic coding the recommended value is 128,000 tokens, the model's maximum. Other work at `xhigh` or `max` effort starts at 64,000. Responses should be streamed when limits are this large.

*Follow-up 3: retest the level.* The service had never set effort, so it had run at `high` on Claude Opus 5. The Claude Opus 5.6 default is `medium`, one level lower than on Claude Opus 5 and earlier Opus models. Teams arriving from Claude Opus 5.5 must also retest, because the same level doesn't yield the same amount of thinking.